Three values are needed before a backend can request Zoom tokens with no user involved: an Account ID, a Client ID and a Client Secret. A developer notes them after opening marketplace.zoom.us, the Zoom App Marketplace, following Develop → Build App and choosing the Server-to-Server OAuth type. The last setup step adds the scopes that the app requires, such as `user:read:admin` or `meeting:write:admin`. The Zoom plugin's authentication-flows guide describes this procedure.